The Claude Marketplace has a separate path for sellers. A company that wants to sell on the Marketplace, rather than buy from it, applies as a partner. Buyers follow a different route: an organization with an existing Anthropic commitment talks to its Anthropic account team to start using that commitment on Claude-powered solutions.